MCP's Enterprise-Managed Authorization extension, part of the Model Context Protocol ecosystem, suits organizations whose compliance requirements call for an auditable authorization trail covering all MCP server access. It also suits organizations that want a simpler experience for employees: staff reach MCP tools with their existing corporate single sign-on (SSO) credentials and do not go through a separate authorization flow for each service.